# Support ticket: "The agent deleted a memory, but the store still has it"

**Reported setup:** Claude Managed Agents (beta), self-hosted sandbox, Go SDK `EnvironmentWorker`. The agent removed an outdated file from its store directory under `/mnt/memory/`. The session went idle, the operator then stopped the session's work item, and the memory is still in the store.

**Reply from support**

This is expected behavior, and three rules explain it.

First, deleting from the store takes confirmation. `MemorySyncDeletions` defaults to `environments.MemorySyncDeletionsEnabled` (`"enabled"` for Python's `memory_sync_deletions` and TypeScript's `memorySyncDeletions`). In that mode the worker removes a memory only after a later sync finds that the local file is still missing.

Second, the idle upload does not help. A regular sync, which follows a tool call, moves data both ways: memories changed in the store are written to disk and the agent's changed files go up. What an SDK worker does the moment a session turns idle is narrower. It uploads changed files, downloads nothing and deletes nothing. With no more tool calls, nothing else syncs until the final sync.

Third, stopping a work item sends no deletions, and neither does a graceful stop of the worker during a session. Both upload new and modified files and remove the store directories. A locally deleted memory is gone from the store only if an earlier sync had already deleted it.

Please also check the worker's configuration. With `environments.MemorySyncDeletionsDisabled` the worker never deletes from the store, and with `environments.MemorySyncDeletionsLogOnly` it only logs what it would delete. None of the three values alters uploads or downloads.